**Questions after installing MCP tunnels with Helm and Workload Identity Federation**

These answers cover the Anthropic Helm chart for MCP tunnels on Claude Platform, a research preview, installed with programmatic access. In that mode the chart's setup component provisions credentials through a federation rule.

**Why did `helm install` pause, and where did the setup Job go?** Setup is implemented as a pre-install hook Job. Helm holds the install until the Job completes and deletes it automatically if it succeeded.

**How do I find my tunnel domain?** There are two places. In the Claude Console, go to the MCP tunnels page at `platform.claude.com/workspaces/default/resources/mcp-tunnels`, use the sidebar's workspace picker to select the workspace holding the tunnel, and open the tunnel's detail page. From the cluster, decode it out of the `mcp-tunnel` Secret:

```bash
kubectl -n mcp-tunnel get secret mcp-tunnel \
  -o jsonpath='{.data.tunnel-domain}' | base64 -d
```

**I left `tunnel.id` empty. Will an upgrade or a token rotation make another tunnel?** It will not. When setup is re-run for either reason, it reuses the tunnel ID already saved in the `mcp-tunnel` Secret.

**My federation rule ID appears in Helm's release history. Is that a leak?** No. The `api.wif.*` values only identify things, so storing them in release-history Secrets carries no risk.

**What does need protection?** The `mcp-tunnel` Secret does, because the setup component puts the tunnel token and the TLS private keys in it. Apply your organization's standard Kubernetes Secret protections to that namespace.